A service sending large prompts to Claude Opus 5.5 with `speed: "fast"` may want to know how close it is to the input side of its fast mode rate limit. The Claude API response answers three questions in its headers. How many input tokens are left is in `anthropic-fast-input-tokens-remaining`. When the limit resets is in `anthropic-fast-input-tokens-reset`. The per-minute maximum is in `anthropic-fast-input-tokens-limit`. These values describe fast mode, the premium higher output rate, whose rate limit is independent of the standard rate limits.